Status 529 Overloaded is how the Claude API reports that demand on the API is high or that service capacity has been reached. The matching error type is `overloaded_error`. The overload is temporary and the error is retryable: send the request again with exponential backoff, increasing the delay between attempts. Because 529 falls in the 5xx range, the Anthropic SDKs retry it automatically, with a default of `max_retries=2`.